**What does the red "/rc failed" in Claude Code's footer mean?**

*There's a red "/rc failed" sitting at the bottom of my terminal and it isn't going away. A teammate gets "not yet enabled" instead. What are these?*

Both relate to Remote Control, and both were improved in Claude Code 2.1.178 (June 15, 2026). The red "/rc failed" indicator marks a Remote Control connection failure. It was made persistent, which is why it stays in your footer.

Your teammate's "not yet enabled" error was expanded in that release to explain its cause: a gate, a check failure, stale entitlement, or org policy. On 2.1.178 or later, have them read the full message to see which of the four applies.